Gareth hosts product briefings over Zoom. He wants a branded layout of video tiles for the meeting and, at the same time, a name tag over his own picture. His developer worries that one has to be switched off before the other starts.

Both can stay on. In the Zoom Apps SDK Layers API, Camera mode and Presentation mode can run simultaneously. Presentation mode is a canvas of full-width participant video tiles, and Camera mode is an overlay on the user's own camera feed. Each starts with `runRenderingContext`:

```javascript
// Presentation mode
await zoomSdk.runRenderingContext({
  view: 'immersive',
  defaultCutout: 'rectangle'
});

// Camera mode
await zoomSdk.runRenderingContext({ view: 'camera' });
```

The limit of one immersive context at a time still holds, and here only Presentation uses the `immersive` view. Starting it requires a meeting host, which Gareth is.